Dmitri, a systems administrator at a media company, corrected the email settings in the Okta app labeled for Claude, yet part of the newsroom still can't reach its seats. Scrolling the application list, he finds a second Claude app that a predecessor created for a different sign-in protocol.

Some organizations configure both an OIDC app and a SAML app for Claude as separate Okta apps. When resolving an Okta SSO/SCIM email mismatch, where SCIM provisioning and single sign-on (SSO) send different emails, the attributes must be aligned in both apps. The mismatch concerns Claude Enterprise plans and Console organizations using SCIM provisioning.

Dmitri checks the SAML app under Sign On → SAML Settings → Attribute Statements and the OIDC app under Sign On → OpenID Connect ID Token → Claims. The safest choice is `user.email` in both, matching the SCIM mapping under Provisioning → To App.